After months of work, Dmitri's language-tutoring add-on is finally listed for Claude users. His co-founder asks three questions at their Monday meeting: where are people installing it, is anyone looking at its page, and what are they typing to find it?

Usage analytics answer these for a plugin submitted to the Claude directory, and they apply once the plugin is live. They show installs broken down by product surface and by version, so Dmitri can tell where the installs come from and which release people have installed. They show how often the listing is viewed. They also show which searches lead to the listing, which gives him the answer to his co-founder's third question. A plugin that is approved but still unpublished has not yet reached the stage where these analytics apply.